# Where Claude Code's features come from

The features a person meets in Claude Code do not all have the same origin, and the origin determines whether a feature is already present, needs vetting or depends on an administrator.

**Shipped with the product.** Two categories arrive with Claude Code. Built-in commands include `/color` and `/btw`. Bundled skills, which ship with the CLI, include `/simplify` and `/loop`. All four are typed the same way, with a leading slash, even though the first pair are commands and the second pair are skills.

**Delivered as plugins.** Plugins differ in who stands behind them. The iMessage plugin is distributed through `claude-plugins-official`, the official marketplace. Community plugins are a separate matter: Anthropic neither reviews nor sanctions them. The "ralph-wiggum" plugin is one example. A user in a managed environment should check with the administrator before installing any third-party plugin.

**Gated by defaults and policy.** Sandboxing, remote control, scheduled cloud jobs and voice start out switched off, and an organization's policy may disable them. A command or flag that answers "not available" most likely belongs to a capability that the workspace admin has not enabled.

Consider an engineer on a company-managed laptop who wants three things: `/simplify`, voice and the "ralph-wiggum" plugin. The first came with the CLI. The second is off by default and may be blocked by policy. The third is unreviewed community software, so the engineer should ask the administrator before installing it.